The ChEMBL connector, Claude's integration with EMBL-EBI's ChEMBL drug discovery database, can be used in Claude Code after it has been connected in Claude. The user signs in to Claude Code with the same Claude account, running `/login` to switch accounts, and then restarts Claude Code. Running `/mcp` afterwards shows a list in which the connector should appear in the claude.ai section. If it isn't shown, the user selects "Show unused connectors" at the end of that section.